**Admin role in a Claude Console organization**

The organization Admin is the only role that can manage members and invitations in a Claude Console organization. Sending invitations to new people and revoking invitations that are still pending both fall under this rule. An Admin does this work on the Members page, found at platform.claude.com/settings/members. Users who hold any other role in the organization cannot manage Console members or invitations.